# Should `prefix_mismatch_behavior` be `"error"` or `"drop_block"`?

On Claude Fable 5.2, the setting `thinking.block_binding.prefix_mismatch_behavior` decides what happens when a request returns thinking blocks after `system`, `tools`, or earlier messages were edited.

| Value | Result | Use it when |
|---|---|---|
| `"error"` (default) | The request gets a 400 error | A mismatch can only be a bug in your code |
| `"drop_block"` | Affected blocks are dropped, and the model continues without that reasoning | You need traffic flowing while you fix the edit |

**Keep `"error"` in production if your code is never meant to rewrite a conversation.** The failure reports ``Invalid `signature` in `thinking` block. The block is bound to a different conversation.`` and begins with the block's position, such as `messages.5.content.0`. A retry policy is no remedy, since the same body fails again.

**Treat `"drop_block"` as temporary.** It needs `thinking-binding-controls-2026-08-01` in the `anthropic-beta` header, and dropping blocks can raise output tokens.

**Avoid the mismatch for planned changes.** Pointing the advisor tool (beta) at `claude-fable-5-2` or `claude-mythos-5-2` alters `tools`. Applied to a running conversation whose earlier thinking is sent back, it fails the check with a 400 error unless `"drop_block"` is set. Introduce the new advisor `model` in new conversations only.

**Find unplanned edits before launch.** Run the test for prefix check failures against your present model, Claude Fable 5.1 or Claude Opus 5.5, before production traffic moves. If you use the MCP connector and haven't pinned a server's tool list, repeat the test on `claude-fable-5-2`. A tool list that shifts between requests counts as an edit for Claude Fable 5.2 blocks, whereas for blocks from those two other models it doesn't.